Samuel built a dashboard that sorts his agents' memory containers by most recent change. One he had just retired jumped to the top of the list, and he suspected a bug.

That behavior is expected for a memory store in the Managed Agents beta of the Claude API on Amazon Bedrock. The `updated_at` field records when the store was last changed, and archiving the store also sets it, though only the first time the store is archived. To tell retired stores apart from active ones, Samuel reads a different field, `archived_at`. It holds the date-time at which the store was archived and is null if the store hasn't been archived. A freshly created store shows `"archived_at": null`, so his dashboard can hide any store where `archived_at` is not null.